A payroll software company keeps the encryption key for its Claude workspaces in its own key management service (KMS). Last month a security engineer disabled that key during a cleanup, and the developers learned about it from customer complaints.

Organization webhooks, a beta feature of the Claude API, can report this kind of break. The company's key is a customer-managed encryption key (CMEK), which the Admin API calls an external key, so two event types apply. `external_key.failed` is sent when the KMS keeps refusing Anthropic's use of a key, as happens when someone disables it or removes Anthropic's access. `external_key.recovered` is sent when, following an `external_key.failed` event, Anthropic uses the key and it works again.

The team lists both types in `enabled_events` when it creates or updates an endpoint through the Admin API under `/v1/organizations/webhooks`.